An eligibility mark set on a user profile applies to Enterprise Frontier Safeguards (EFS) and to zero data retention (ZDR) alike, because Claude Platform uses the same mark for both. That changes how a platform ends EFS for a customer whom it will serve with ZDR. The platform leaves the mark where it is and does just one thing: it moves the customer's traffic off EFS.